`VectorDB.search(query, k=5, similarity_threshold=0.75)` finds relevant chunks in the Claude Cookbook guide to retrieval augmented generation (RAG), published July 2, 2024. The Python method embeds the query with Voyage AI's `voyage-2` model, scores every stored chunk with a NumPy dot product, and orders the scores from highest to lowest. It returns at most `k` results that meet the threshold, each holding `metadata` and `similarity`. Calling it with no data loaded raises a `ValueError`.

```python
if not self.embeddings:
    raise ValueError("No data loaded in the vector database.")
similarities = np.dot(self.embeddings, query_embedding)
top_indices = np.argsort(similarities)[::-1]
```